**A trust prompt when adding a folder**

Adding a folder you haven't yet trusted to a local Claude Code terminal session brings up the trust prompt, and a run started with `claude --bg` refuses that folder instead of prompting. This handling came with Claude Code 2.1.326, released on November 16, 2026. It covered both ways of adding the folder: the `/add-dir` command and the `--add-dir` flag.